`orgPluginSettings` in Claude Desktop on 3P (since version 1.8089.0) holds one object per plugin-delivered MCP server. The required `serverName` is the server's name as the plugin declares it, capitals included. The `tools` array carries per-tool approval locks, and each lock needs two fields: `toolName`, the MCP tool name as the server reports it, and `permission`, which is `allow`, `ask` or `blocked`. The names below are placeholders.

```json
{
  "orgPluginSettings": [
    {
      "serverName": "ExampleServer",
      "tools": [
        { "toolName": "example_tool", "permission": "ask" }
      ]
    }
  ]
}
```